**Advice column: "My coding tutor on Claude Sonnet 5 explains too much"**

*We moved a programming tutor from Claude Sonnet 4.6 to Claude Sonnet 5 on the Claude API. One-line syntax questions get tidy replies, but design questions now run long and over-explain. I added "do not over-explain" and I'm tempted to rewrite the whole prompt. Should I?*

Hold off on the rewrite. Existing Claude Sonnet 4.6 prompts perform well on Claude Sonnet 5 as they stand, and coding is among the model's particular strengths, along with agentic tasks. You have one behavior to tune.

The pattern you describe is expected. Claude Sonnet 5 has no fixed verbosity; it calibrates length to how complex the task is, which usually gives short answers to simple lookups and longer ones to open-ended analysis. A product that depends on a certain style may need to say so in its prompt. A general instruction for shorter output looks like this:

```text
Provide concise, focused responses. Skip non-essential context, and keep examples minimal.
```

For the specific habit of over-explaining, reconsider the prohibition. With Claude Sonnet 5, positive examples of appropriately concise communication tend to work better than negative examples or instructions about what to avoid. Write a sample student question and the brief answer you would want, and put the pair in the prompt.

If cost is also a concern, test the effort parameter, which trades intelligence against token spend, at `medium`. That level fits cost-sensitive uses that can give up some intelligence for fewer tokens. Claude Sonnet 5 follows effort levels strictly, especially at the low end, and at `medium` and `low` it confines its work to what was asked without going beyond the request.